**Surely a session accepts more than chat messages?**

*First week with Claude Managed Agents. So far I only know how to talk to the agent. What else can my backend tell a session?*

Your backend can send six event types to `POST /v1/sessions/{id}/events`:

- `user.message` delivers a user message.
- `user.interrupt` interrupts the agent while it is running.
- `user.tool_confirmation` approves or denies a tool call that paused for approval.
- `user.custom_tool_result` supplies the result of a custom tool call.
- `user.define_outcome` starts a rubric-graded iterate loop.
- `system.message` appends privileged system-level context for the current turn and every later one.

Five of them begin with `user.`. The sixth, `system.message`, is model-gated, so check that the agent's primary model supports it before you rely on it.